Two colleagues at a logistics startup disagree. Nadia wants to build a system that picks out relevant passages before calling Claude, while Ben would rather paste documents straight into the prompt and ship sooner.

The system Nadia has in mind is Retrieval Augmented Generation (RAG): documents are broken into chunks, and only the chunks relevant to a question are included in the Claude API prompt. It is especially valuable in three situations: very large documents, multiple documents, or a need to optimize cost and performance. Ben's caution has merit too, since RAG brings many technical decisions and more work than including everything in a prompt. To settle it, they need to analyze their particular application and judge whether RAG's benefits outweigh that complexity.